**Q: How do I get Qodo Skills to hold Claude Code to my team's standards? Is there something I need to say?**

There is a phrase, and timing matters. With the Qodo Skills plugin, you say either of these before writing or modifying code:

```
get qodo rules
```

```
load coding rules
```

Both serve the same purpose, which is enforcing your team's coding standards. The plugin's skill for this job is `get-qodo-rules`, which fetches those standards from the Qodo API and applies them during code generation, refactoring, and review tasks. Say the phrase first and then start the coding work, so that the rules are loaded ahead of the changes they are meant to govern.